In a Node service that renews business licenses on government websites, the branch for "an earlier browser step went wrong" holds only a bare `continue`. The leftover actions don't run, which is right, but Claude gets no result for them.

The browser use tool expects an answer for those calls too. With the beta browser toolset in Anthropic's TypeScript SDK and no tool runner, the branch pushes an error `tool_result` before it moves on:

```typescript
const NOT_EXECUTED = "Not executed: an earlier action in this turn failed.";

if (failed) {
  results.push({
    type: "tool_result",
    tool_use_id: call.id,
    toolset_name: call.toolset_name,
    content: NOT_EXECUTED,
    is_error: true
  });
  continue;
}
```

Here `call` is the `tool_use` block being skipped, `failed` records that a previous call in this turn returned an error, and `results` is the turn's array of `tool_result` blocks. The `NOT_EXECUTED` text has to be sent exactly as written.